A dashboard of compliance status, an analysis of gaps between requirements and the current state, a checklist for audit prep and a plan for collecting evidence are four deliverables that Claude is told to produce under one skill of Anthropic's Operations plugin. The skill that names these outputs is `compliance-tracking`, in the anthropics/knowledge-work-plugins repository.